An editing tool has nothing to act on while no document is open, so an MCP App can switch it off until one is. The set of app tools that Claude can call in a view (one rendered instance of the app's UI) isn't fixed at connection time: tools can be enabled, disabled, updated, removed, or added later. For the first four, keep the value returned at registration and call `enable()`, `disable()`, `update()`, or `remove()` on it. For an addition after `connect()`, register once more. Both the returned handle and the extra registration come from `app.registerTool`, which needs `@modelcontextprotocol/ext-apps` 1.7.0 or later.